Getting a Claude Code skill to activate at the right time is the subject of three recommendations: make the description clearly indicate when to activate, test that expected queries do activate the skill, and keep its trigger conditions from overlapping with those of other skills. Two further recommendations concern scope and layout, namely staying within a single domain and, for complex skills, placing reference materials in subdirectories. Together they form the Best Practices list of `example-skill`, the template in anthropics/claude-plugins-official.